**A permission entry in List Compliance Role Permissions**

The `data` array in the example response of List Compliance Role Permissions, a Claude Compliance API endpoint, holds one permission entry. That entry has three fields: `action`, `resource_id` and `resource_type`. In the sample, `action` is `claude_code` and `resource_type` is `organization`, while `resource_id` is `a1b2c3d4-e5f6-4789-a012-3456789abcde`.

```json
{
  "action": "claude_code",
  "resource_id": "a1b2c3d4-e5f6-4789-a012-3456789abcde",
  "resource_type": "organization"
}
```